Step 1 of the skill-creator guide in Anthropic's plugin-dev plugin is titled "Understanding the Skill with Concrete Examples." It asks the author of a Claude skill to understand clearly, through concrete examples, how the skill will be used. Those examples can come directly from the user, or they can be generated and then validated with user feedback. The guide permits skipping the step only when the skill's usage patterns are already clearly understood, and it notes that the step remains valuable even for an existing skill.